A QA tester is handed a freshly deployed Zoom integration and has five minutes to report whether it is basically alive. He needs a few fast checks rather than a full test plan.

The "Quick Probes" step of the Rivet SDK 5-Minute Preflight Runbook supplies four. The runbook belongs to the partner-built Zoom plugin in Anthropic's `anthropics/knowledge-work-plugins` repository and targets `@zoom/rivet` apps.

The client should start and bind to the expected port or ports. Webhook verification should succeed for the subscribed events. For each active module, one API call and one event callback should complete successfully. When applicable, the User OAuth install and callback flow should work end-to-end.

If the app uses both the Meetings and Team Chat modules, the third probe is run once for each. The runbook's decision tree follows the probes and maps symptoms to causes.